**Regional endpoints, Priority Tier, and traffic in a Claude Sonnet 5.6 migration**

Regional endpoints must be replaced if you call the model through Claude Models on Google Cloud (Google managed) and are migrating to Claude Sonnet 5.6 from Claude Sonnet 4.6, Sonnet 4.5, Sonnet 4, or Haiku 4.5. From those same four models, anyone with a Priority Tier commitment should plan capacity without Priority Tier. Claude Sonnet 5.5 has a different step: move heavy traffic gradually on the Claude API.